Three limits let a Claude-based product take freely worded passenger questions and remain non-promptable on Claude Platform. Replies draw on nothing beyond the developer's flight data, its policies, and the bookings of the customer who is asking. Before any reply is shown, it is checked against that material. Requests for anything else get declined. Together these amount to limited output, which is why the typical airline support assistant is classified as non-promptable and not promptable.